The light mechanical audit is a prompt review done before the model × effort grid (the set of model-tier and effort pairings) in a cost-reduction search for a Claude app. Whether it alone rescues failing cheaper pairings is untested. The one measured rescue came from a round-3 cleanup driven by transcripts. An earlier program saw audited pairings score far above swap-only ones, where just the model was changed, on the same eval. That suggests the audit recovers much of the gap but counts as suggestive, not measured.